# Help desk questions: denied requests across Claude apps

These answers are for staff at Claude Enterprise organizations with Inference hooks, where an AI security server allows or denies governed requests before Claude handles them.

**A claude.ai user retyped the message without the problem text. Why wasn't that enough?**
The original remains in the conversation and is sent again. The user should edit the denied message or an earlier one, or begin a new chat. This holds for Claude Desktop and the mobile apps too.

**Does editing drop attached files?**
On claude.ai on the web and in Claude Desktop, attachments go out again with the edit unless the user removes them. A Cowork edit also resends attached files.

**Which Cowork control should the user pick?**
Editing suits a denied message that is the user's most recent one. **New task** is the choice when the content lives in a file or further back in the conversation. **Restart from here** sends the same message again with no changes.

**A Slack user sent `@Claude !restart` to Claude Tag and was denied again. What went wrong?**
The likely cause is order. A restarted session rereads whatever is still in Slack, so the user must first edit the denied message, or delete it if it is a reply. Then `@Claude !restart` goes out on its own, in the thread or at the channel's top level, wherever Claude was answering.

**A voice call ended with a general error. Could that be the hook?**
It could. A denial in voice mode usually ends the call that way, without showing the deny reason. Voice prompts and tool calls are sent to the endpoint, but a small share of tool calls isn't, so Inference hooks shouldn't be the sole control for voice.